`event_start` and `event_delta`, the live-preview events of Claude Managed Agents (beta), sit in the middle of a fixed sequence whenever a turn completes normally on a stream that opted into previews:

```
session.status_running -> span.model_request_start -> event_start -> event_delta (zero or more) -> agent.message (buffered) -> span.model_request_end
```

Two events come before the preview: the session reporting that it is running, and the start of model inference. Two come after it: the complete `agent.message` and the end of inference. The order holds for normal turns only, since an error or an interrupt may leave out the buffered message.